When memory use matters in a TypeScript application that streams from the Claude API, skipping accumulation helps. The helper `client.messages.stream(...)` builds up a final message as events arrive, and that costs memory. An application that only needs the events can take a plain async iterable with no final message object. In the Anthropic TypeScript SDK, that leaner option is `client.messages.create` called with `stream: true`.